The Learn with Coursera plugin, found in the Claude plugin marketplace, delivers one of four kinds of resource after it searches Coursera's catalog. The options are a structured course, a hands-on project, a short video, or a live roleplay session. Before searching, the plugin asks the user about their preferred learning format, along with their topic and familiarity level. Delivering the resource requires the Coursera connector to be enabled.